A customer who contacts Anthropic support about an auto-connect (enterprise managed authorization) problem with an MCP server can point to the specific token exchange or issuer request by quoting an opaque identifier from the Claude Compliance API. The `mcp_server_managed_auth_token_exchanged` and `mcp_server_managed_auth_issuer_registered` activities, listed by GET `/v1/compliance/activities`, may each carry it. The optional field that holds this identifier is `correlation_id`.